**I assumed deleting the EFS CloudFormation stack would take the bucket policy with it. Is that right?**

It isn't: the policy outlives the stack. The Enterprise Frontier Safeguards (EFS) template for a customer-held Amazon S3 bucket declares the policy resource like this:

```yaml
RetentionBucketPolicy:
  Type: AWS::S3::BucketPolicy
  DeletionPolicy: RetainExceptOnCreate
  UpdateReplacePolicy: Retain
```

With those settings, `RetentionBucketPolicy` remains in place after you delete the stack. The bucket, its lifecycle rules and the KMS key stay too, and retained data remains until you delete it. One practical effect is that the policy's `NobodyHardDeletesSlabVersions` statement, which denies permanent deletion of versions under `slab/` and `safeguards-data/slab/`, is still there after the stack is gone. Remove it before you try to empty the bucket.